Working with one user profile on Claude Platform on AWS goes through `/v1/user_profiles/{id}`, where the HTTP method decides the IAM action: `GET` needs `GetUserProfile`, `POST` needs `UpdateUserProfile`, and `DELETE` needs `DeleteUserProfile`. On the collection `/v1/user_profiles`, `POST` maps to `CreateUserProfile` and `GET` to `ListUserProfiles`. None of those five permits creating an enrollment URL, since `POST /v1/user_profiles/{id}/enrollment_url` requires `CreateUserProfileEnrollmentUrl`. The service prefix is `aws-external-anthropic`, and user profile calls are logged as CloudTrail Data events.